The Sourcegraph plugin for Claude Code has five uses named in its Claude plugin marketplace listing. A user can explore unfamiliar codebases, trace how symbols are used across repositories, investigate incidents through commit history, audit code for security patterns, and assess the impact of refactors before making changes. The listing credits these uses to the plugin's twelve integrated tools for search, code navigation and analysis.